Developers keep committing to a large, old repository that a build engineer must prepare for an in-place upgrade by agents. Nobody knows exactly what depends on what.

Anthropic's article "How to prepare for AI-driven code modernization projects" lists the codebase and CI/CD prerequisites. The first is a dependency map grounded in build and compile logs, import analysis, or runtime traces. The code modernization plugin's `map` command is a good starting point, but more extensive upfront work may be needed depending on the size and age of the codebase.

The rest are planned treatment of any dependencies or packages as part of the target definition, a compatibility check ready to add to CI/CD if needed, an agreed code-freeze policy if modernizing in place, and a communication plan for active developers covering any code freezes and new compatibility requirements.